Willow is an AI agent governance platform that appears among the integrations built on the Claude Compliance API, the API through which security and compliance tools monitor Claude activity. Willow assigns an identity to every AI agent and gives each one permissioned access to the right tools and skills. It also keeps a full audit trail. The Claude Compliance API that Willow connects to is available to Claude Enterprise plans and Claude Platform customers.